**Q: I'm new to this and keep seeing "mindsets" listed next to skills and access in Claude Academy's AI fluency material. It sounds a bit soft. What does it mean, and why would a manager care?**

In the AI fluency ecosystem from the tutorial "Building AI-fluent organizations," mindsets are what people believe about AI: what it can and can't do, and what place it has in their work. They matter because they shape whether people experiment at all. For a manager, the practical use is direction. Understanding which mindsets people in your organization hold tells you where to focus your efforts. Mindsets are one of three interconnected levers, alongside skills and access.